**Q: Does the Claude API tell me when a federation rule was created, changed or archived, and by whom?**

It does. A workload identity federation rule returned by the Get Federation Rule endpoint (`GET /v1/organizations/federation_rules/{federation_rule_id}`) includes three pairs of timestamp and actor fields: `created_at` with `created_by_actor_id`, `updated_at` with `updated_by_actor_id`, and `archived_at` with `archived_by_actor_id`. This excerpt uses placeholder actor IDs:

```json
"created_at": "2024-10-30T23:58:27.427722Z",
"created_by_actor_id": "created_by_actor_id",
"updated_at": "2024-10-30T23:58:27.427722Z",
"updated_by_actor_id": "updated_by_actor_id",
"archived_at": "2019-12-27T18:11:19.117Z",
"archived_by_actor_id": "archived_by_actor_id"
```

Reading these fields takes an OAuth access token with the `org:admin` scope, for example from `ant auth login --scope org:admin`. The endpoint does not accept Admin API keys.